An operations lead at a logistics firm has been asked to sketch, on one whiteboard, how an AI assistant might spread from a first experiment to something whole teams rely on. She wants a sequence that has already worked somewhere else.

Anthropic's guide "Deploying Claude across your organization" offers one for Claude Cowork. It reports that adoption followed the same arc across very different companies and across teams at Anthropic. That arc has four stages, in order:

1. Connect Claude to real work.
2. Get one deliverable back.
3. Encode what worked as a skill.
4. Bundle and share it.

Each stage feeds the next. The deliverable shows what worked, the skill records it, and the bundle passes it on. Her whiteboard can carry those four lines, since the guide presents them as the pattern common to every group it describes.